To have several agents or subagents work together in the Claude Managed Agents beta, configure the agent in two places. Its system prompt gets a line telling it when to start a run (a background workflow run). Its configuration gets a block of type `multiagent_20261001` that defines subagents and enables workflows. Expect to deal with session threads and with tool confirmations that are cross-posted. The block goes in the agent's `multiagent` field, shown here with the subagent definitions omitted:

```
multiagent: {type: "multiagent_20261001", subagents: {...}, workflows: {type: "enabled"}}
```